**What a generic log client is missing**

Two headers, `x-api-key` and `anthropic-version`, have to be added before standard tlog-tiles tooling can read your Access Transparency transparency log (beta), and a parent-organization key additionally calls for the `organization_id` parameter. A small wrapper supplies these. The client must also handle ECDSA note keys. With that in place, it can skip the optional proof endpoints and derive both consistency and inclusion proofs from the log's main interface, its hash tiles.